**Q: I assumed my Flutter app should sign its own Zoom Video SDK token right before joining. Is that how the Zoom plugin for Claude does it?**

No. In the Flutter Video SDK session join pattern from the Zoom plugin (`partner-built/zoom-plugin` in anthropics/knowledge-work-plugins), the backend signs the session token, which is a JWT (JSON Web Token). Signing is the first step of the flow and comes before the app builds its config. The app then passes the signed value in the `token` field of `JoinSessionConfig`, the object that describes the join:

```dart
final joinConfig = JoinSessionConfig(
  sessionName: 'my-session',
  token: '<VIDEO_SDK_JWT>',
  userName: 'Mobile User',
  audioOptions: {'connect': true, 'mute': true},
  videoOptions: {'localVideoOn': true},
);
```

The placeholder `<VIDEO_SDK_JWT>` marks where the backend-signed token goes.